A remote session that belonged to a claude.ai project can still exist after that project has been deleted. This applies to projects in the new projects experience at Claude Enterprise organizations. Remote sessions are among the things the delete targets, which makes the gap easy to overlook: some of them can be left behind. The operation with this limit is Delete project in the Compliance API, called with a Compliance Access Key (`sk-ant-api01-...`).